# Questions and answers: `webhooks().unwrap` in the Anthropic Java SDK

These answers concern webhooks sent by Claude Managed Agents (beta) and received by a Java service that uses the Anthropic Java SDK.

**Does my handler have to check signatures itself?**
No. `client.beta().webhooks().unwrap(...)` checks the signature and the timestamp, then parses the event and returns it.

**How do I learn that verification failed?**
The method throws `AnthropicWebhookException` instead of returning an event.

**The call has no secret argument. Where does the secret come from?**
A client built with `AnthropicOkHttpClient.fromEnv()` reads it from the environment variable `ANTHROPIC_WEBHOOK_SIGNING_KEY`.

**My web framework has already parsed the JSON. Can I serialize it again and pass that?**
No. The body must be the request body exactly as received, never a re-serialized copy. Capture the raw body before any parsing.

**What form do the headers take?**
Gather them in a `Map<String, List<String>>` and wrap the map in the SDK's `Headers` type with `putAll`.

**What does the whole call look like?**

```java
import com.anthropic.client.okhttp.AnthropicOkHttpClient;
import com.anthropic.core.UnwrapWebhookParams;
import com.anthropic.core.http.Headers;

var client = AnthropicOkHttpClient.fromEnv();

// rawBody: the request body as received
// requestHeaders: Map<String, List<String>>
var webhookEvent = client.beta().webhooks().unwrap(UnwrapWebhookParams.builder()
    .body(rawBody)
    .headers(Headers.builder().putAll(requestHeaders).build())
    .build());
```

**Which packages hold the two helper classes?**
`UnwrapWebhookParams` is in `com.anthropic.core`, and `Headers` is in `com.anthropic.core.http`.